**Our gateway picks a model per turn based on how hard the question looks. Anything to watch for when we add Claude Fable 5.2 to the pool?**

Watch the thinking blocks. Most models can't read the ones Claude Fable 5.2 produces, so a conversation that changes models keeps its reasoning on some switches and loses it on others. The loss can be silent: moving a conversation from Claude Fable 5.2 back to Claude Fable 5.1 drops those blocks with no error. List every switch your gateway can make, and check each one to see whether the reasoning survives. Fallbacks need the same review as routers, because they also move a conversation from one model to another.